An operations manager, Thandeka, builds a "stale projects" report from last-updated dates. One project lands on the list even though its owner insists that messages were sent in it yesterday.

The explanation is the `is_coordinated` field returned by the Compliance API's List projects endpoint, `GET /v1/compliance/apps/projects`. When it is true, the project's conversations are remote sessions; when it is false, they are chats. A true value changes how three other fields behave:

- `updated_at` moves only when the project's own record changes. A message in one of its sessions does not move it.
- `is_private` is always true.
- `deleted_at` is always null.

The disputed project has `is_coordinated` set to true, so its old `updated_at` says nothing about recent messages. Thandeka stops labelling such projects stale on that date alone.